**Q: We keep staging and production in separate Claude Console workspaces. Can a single `ant auth login` cover both?**

It can't. An interactive sign-in issues a token that is scoped to one workspace at most. To reach a second workspace, sign in again under its own named profile, which is the `ant` CLI's name for a stored sign-in:

```bash
ant auth login --profile other-ws

# Skip the browser's workspace picker:
ant auth login --profile other-ws --workspace-id wrkspc_01...
```

Without `--workspace-id`, you choose the workspace in the browser. With one profile per workspace, you then switch between them, for example with `ant profile activate default` or by adding `--profile other-ws` to a command.